**Q: Some runs in our last eval died with 400s about thinking blocks. We kept the score anyway. Usable as a starting point?**

Not as a clean one. Preserved thinking is the Claude API check, on models such as Claude Fable 5.2 and Claude Sonnet 5.5, that a replayed `thinking` block still matches the system prompt, tools and messages that produced it. An eval score from your current harness (the code that builds your requests) is a clean baseline for the migration only if its runs received no 400s from that check. Yours received some.

When a score exists, write it down before any fix, next to the share of conversations with a history break and the turn where each first breaks.